**Q: Someone on my team mentioned an Anthropic webinar about agents that focuses on Europe. What is it, and do I have to attend live?**

That is "Building with Claude in Europe: Agent Fundamentals", and it is offered on demand, so there is no live session to catch. The webinar comes from Anthropic and Mesh-AI, and it is billed as a technical deep-dive into building production-ready AI agents with Claude. Three themes run through it: the fundamentals of agentic AI, real-world deployments across European customers, and how to evaluate and deploy agents safely, at scale. The featured speakers are Adriaan Engelbrecht, from Applied AI at Anthropic, and Steve Bryen, CTO at Mesh-AI.